**Evaluating the Anthropic Rust SDK for a long-lived project. If the Claude API gains something the crate hasn't modeled, what are my options?**

You have three, one for each kind of gap. The Rust SDK is itself in beta, and minor releases before 1.0 can include breaking changes.

- An unknown request parameter goes out through `extra_field()` on the params.
- An unknown response field becomes readable once you convert the message with `serde_json::to_value(&message)?`.
- An unknown endpoint is reachable through the client's HTTP methods: `get()`, `post()` and the others.

```rust
let params = params.extra_field("new_parameter", true);
let message = client.messages().create(params).await?;
let fields = serde_json::to_value(&message)?;

let body = json!({ "name": "my-widget" });
let widget: Value = client.post("/v1/widgets").json_body(&body).await?;
```

The names `new_parameter` and `/v1/widgets` stand in for whatever the API added.